Thirty thousand calls a day to one company's line is the hypothetical volume at which an AI agent's phone calls would eventually be better replaced by an agreement to handle the work programmatically, at the API layer, for users. The figure is an illustration and not a measured call count. It comes from Aaron Dignan, Rocket Money's VP of Product & AI, who used it in an Anthropic Q&A to describe what becomes possible once Rowan, the company's Claude-based financial assistant, acts at scale.